**How do I fetch one specific memory through Amazon Bedrock? I only need a single item, not the whole store.**

Use the Claude API's Retrieve a Memory endpoint on Amazon Bedrock. It is a GET request to this path:

```
GET /anthropic/v1/memory_stores/{memory_store_id}/memories/{memory_id}
```

A memory is a text document kept at a path inside a memory store, and this call returns exactly one of them. You fill in the ID of the store and the ID of the memory you want. The documented example request sends it to `https://bedrock.$AWS_REGION.amazonaws.com` with the beta header `anthropic-beta: managed-agents-2026-04-01`, and the response is a single `BetaManagedAgentsMemory` object.